**Q: We're on a Claude Desktop build older than 18.19841.0. I set one update key by MDM and a bunch of unrelated local settings were ignored. Bug?**

That is how those versions work. Before Claude Desktop 18.19841.0, most app-behavior keys (the keys for things like update policy, restart windows and the network proxy) formed one group. A managed profile that set any key in the group made Claude Desktop ignore other sources' values for the whole group. On those versions, put every app-behavior key that you use in the profile. Take care to add only keys that the installed version recognizes, and update a device before adding a key that its version doesn't know.